**Our cost-cutting checklist has a line that says "disable thinking on all Claude calls." Should I apply it across the board?**

Don't apply it blindly. Some current Claude models reject a request whose `thinking` configuration is disabled, or is given a token budget, and return a 400 error. A blanket change could break those calls instead of making them cheaper. Before editing `thinking` for any model, look up which configurations that specific model accepts. If your goal is less spend on reasoning, the effort parameter (`output_config.effort`) is the intended control on models that support it. Lower effort trades some capability for cost, so test each level against your evaluation. I'd rewrite the checklist line as "check what the target model accepts, then tune effort."